# State Files, Flag Files and Lock Files Compared

Three kinds of file under `.claude/` coordinate Claude Code slash commands in the advanced-workflows reference, a document in the command-development skill of the plugin-dev plugin (Anthropic's claude-plugins-official repository). They carry different information and serve different ends.

| Kind | Example path | Purpose |
|---|---|---|
| State file | `.claude/plugin-name-workflow.local.md` | Records workflow progress |
| Flag file | `.claude/feature-complete.flag` | Lets commands signal each other |
| Lock file | `.claude/deployment.lock` | Prevents concurrent execution |

The state file is a plugin-specific `.local.md` file. Its YAML frontmatter carries fields like `workflow`, `stage`, `started`, `environment`, `branch`, `commit`, `tests_passed` and `build_complete`, and its Markdown body lists the current stage along with completed and pending steps.

A flag file is tested for its existence. In the Cross-Command Communication pattern, a command with `allowed-tools: Write` creates the marker, and another command, such as one that generates release notes, looks for it:

```markdown
if [ -f .claude/feature-complete.flag ]; then
  Feature ready for release notes
fi
```

The lock file is tested the same way, with `if [ -f .claude/deployment.lock ]`, but finding it has the opposite effect. Under the Workflow Locking pattern, a start-deployment command that finds the lock reports that a deployment is already in progress, tells the user to wait for completion or run `/deployment-abort`, and exits. With no lock present, it creates one and goes ahead. A separate completion command clears the way for the next deployment:

```markdown
rm .claude/deployment.lock
```